**Looking for a deleted explanation in the log**

Someone at a parking-garage payment startup cleared a security sign-off last week. A developer now wants to know who originally made it and what reason they wrote.

The sign-off was a Security posture attestation, a record made in claude.ai of how an organization stands on a security control. Clearing it ended Anthropic's normal storage of its fields and of its comment, the written answer saved with it.

The Activity Feed may answer the first question. It can hold a separate record of who attested, and that record is not deleted when the attestation is cleared or replaced, when the attesting account is deleted, or when the organization is deleted. It cannot answer the second, because the record never includes the comment. For the reasoning, the developer will have to ask the person.